**Can I still make Claude Sonnet 5.5 always call a tool?**

*My extraction pipeline on Claude Sonnet 5 forces a specific tool on every request. I haven't migrated yet, but surely that's a basic feature that carries over?*

It didn't carry over. When Claude Sonnet 5.5 (`claude-sonnet-5-5`) launched on September 28, 2026, forced tool use returned a 400 error on that model. Forced tool use means the `tool_choice` types `any` and `tool`, and both were affected, so changing from one to the other does not avoid the error.

Anthropic listed this among five ways that code written for Claude Sonnet 5 can break on Claude Sonnet 5.5. Before migrating, search your pipeline for requests that set `tool_choice` to either type and rework them.